**Background shell jobs and background subagents in Claude Code**

Not everything sent to the background in Claude Code has to be a regular Claude session. If the work is a plain shell command, pairing `--exec` with `--bg` launches it as a background job, with no Claude session involved. If the work belongs to one particular subagent, pairing `--agent` with `--bg` runs that subagent in the background:

```bash
claude --bg --agent my-custom-agent "investigate the flaky test"
```

The long spelling `--background` can stand in for `--bg`.